**We allowlist agents by ID. If a customer on Claude Managed Agents uses an inline agent or runs an outcome evaluation, will some brand-new ID show up in the grant?**

In those two cases the grant carries the ID of the session's agent. The relevant claim is `agent_id`, which Anthropic sets in each workload authorization grant (the short-lived JWT sent to your token endpoint; beta and available by request). Ordinarily it is the ID of whichever agent makes the call, for example `agent_011CYm1BLqPXpQRk5khsSXrs`. For an inline agent or an outcome evaluation, Anthropic fills it with the session agent's ID instead, so that is the ID your allowlist entry has to match.